**Windows SSH hosts on Claude Platform on AWS**

A Windows host for a Claude Desktop Code session over SSH needs either an API key or a helper script as the authentication method when the provider is Claude Platform on AWS. A helper script is a script on each device that prints the key. Without a launcher, Claude Desktop passes that key to the SSH host, where the same user account or a root user can get it, so a helper script that prints a short-term key is preferable.